The `params` object of each request in a Message Batch, which holds that request's standard Messages API parameters, is validated asynchronously by Claude's Message Batches API. Any validation errors are returned once processing of the entire batch has ended. For that reason, the recommended check is to verify the request shape with the Messages API first and build the batch afterward.